Running, final, first and late are terms for `tool_result` blocks in async tools, a Messages API feature of Claude Opus 4.8 and newer models that needs no beta header of its own. A running result has `status: "running"` and leaves its call open, while a final result is any other `tool_result` block and ends the call. The first result sits in the `user` message right after the call, and every later result for that call is a late result. The running/final pair describes a block's effect, and the first/late pair describes when the application sends it.